Payment demands, breach/cure notices, cease-and-desist letters, employment separations and preservation demands all call for context to be captured before anyone drafts. A user facing one of these, or simply preparing a demand letter and wanting intake done first, is the intended user of a skill that takes the arguments `[title] [--full]`. That skill is demand-intake, found in the litigation-legal plugin in Anthropic's claude-for-legal GitHub repository.